**Where a fetch's URL and retrieval time are stored**

To find which address was fetched and when, look inside the success content of a web fetch result in Claude's beta Messages API. The address is the required `url` string. The time is an ISO 8601 timestamp in `retrieved_at`, which can be omitted or null. The fetched material sits next to them in `content`, shaped as a document block (`BetaRequestDocumentBlock`). All three belong to the object with type `web_fetch_result`, which is nested in a `web_fetch_tool_result` block.